**Separation of planes in the Zoom plugin's distributed meeting architecture**

"Separation of planes" is the first core consideration in the distributed meeting architecture that the partner-built Zoom plugin (anthropics/knowledge-work-plugins) documents for high-volume meeting creation. It divides the system in two. The command plane holds the REST APIs that create and update meetings. The event plane handles webhook ingestion and asynchronous projection, meaning that incoming Zoom webhook events are taken in and then applied to stored meeting state by separate workers rather than during the request itself.